**Q: Agent Battle setup says `bot failed — see /tmp/mc-bot.log`. What am I looking for in there?**

Usually one of two messages, according to the `/cwc-setup` playbook for the Agent Battle workshop in anthropics/cwc-workshops. The bot is the local Minecraft bot that your cloud agent drives, and `/tmp/mc-bot.log` is where its failure is logged.

`Cannot find module` indicates that the npm install was incomplete.

`ECONNREFUSED` indicates that the server was not up yet. The remedy is to wait 10 seconds and run setup again:

```bash
./setup.sh
```

These two are the usual causes and not the only possible ones. For an error that the playbook doesn't cover, the command tells Claude to explain what it sees and ask whether you want it to dig in.